Noor, a backend developer, likes to clear things out fast. She is moving to a Claude account under a new email address, and her instinct is to wipe the old account first and sort out the Max subscription and phone number afterward.

The order should be the reverse, with deletion as the last step. Noor first cancels the paid plan (this applies to Pro and Max) under Settings > Billing by clicking "Cancel" in the Cancellation section. Next, since she wants the same phone number for verifying the new account, she asks the Support team to unlink it, cc'ing the old email address. Only after both are done does she open Settings > Account, click "Delete Account" and follow the prompts. Deletion is permanent and takes away access to saved chats.